**The `region` field of `zoom` (Claude Messages API)**

`region` is the field of `ComputerZoomInput`, the input to the computer toolset's `zoom` action in the Claude Messages API. It names the rectangle to capture as an array of numbers ordered (x0, y0, x1, y1). Both `minItems` and `maxItems` are 4, so the array holds exactly four values. The coordinates belong to the full-screenshot space and are not physical display pixels. The values shown here are only an example:

```json
{ "region": [0, 0, 640, 360] }
```